Sometimes a Managed Agents agent on Claude Platform should stay on one numbered version of a custom skill. The first step is learning which versions exist, and the Skills API answers that with List Versions:

```http
GET /v1/skills/skill_abc123/versions
```

The chosen number then goes into the skill reference, meaning the skill's entry in the `skills` list of the agent definition. An entry that makes no choice gets `"latest"`, the default, which can also be written out explicitly. The optional field that holds either value is `version`.